**Three kinds of custom category for the Claude Code Security Reviewer Action**

The Claude Code Security Reviewer Action's documentation, in its tips for writing effective categories, suggests three kinds of custom category to add to the security audit. Technology-specific categories add checks for your tech stack. Compliance-focused categories add regulatory requirements. Business-logic categories add domain-specific vulnerabilities. The examples it shows for the three are "GraphQL Security", "GDPR Compliance" and "Payment Processing".